**A tool handler that waits for idle stalls run threads**

A client that handles tool calls only after `session.status_idle` can leave a workflow run's thread waiting in Claude Managed Agents (beta). A run's agents work in separate threads, and the session can remain `running` as long as the other threads are busy. Answer each tool call or tool confirmation the moment its event shows up on the primary stream, copying the event's `id` into `tool_use_id` or `custom_tool_use_id`. To see which thread made the call, read the event's `session_thread_id` (`sessionThreadId` in Java, `sessionThreadID` in PHP).